**`x-load-test-user` header**

`x-load-test-user` is a request header that a Claude apps gateway accepts while `load_test_mode`, its canned-reply load-testing mode, is on. The value is a whole number of up to seven digits. The gateway counts each number as a separate developer, and gives that developer the email and groups of the developer whose token came with the request. The mode requires Claude Code v2.1.282 or later on the gateway server.

```
x-load-test-user: 1042
```